**A task list filled in before any advice arrived**

If an executor model populates its todo list first and consults a stronger model afterward, the stronger model's plan did not shape that list. Prompting for the reverse order lets the plan flow into the todo list or any similar planner-like tool. On the Claude Messages API, the consultation happens through the advisor tool (`advisor_20260301`, beta). Anthropic's suggested system prompt encourages calling it early, and developers supplement that prompt with their own sentence naming the agent's planner tools.